At boot, the server of the Claude Managed Agents × CopilotKit finance assistant quickstart learns the agent and environment IDs and the agent's version from a lockfile that `ant apply` wrote. In a project of one's own, the README advises committing that lockfile; in anthropics/claude-quickstarts it is ignored, because each reader provisions separate resources. The lockfile's name is `claude-lock.json`.